A newly appointed administrator clicks through every menu in Claude Desktop looking for the place to manage his agency's users and settings. He finds Chat, Cowork, and Code, but nothing for administration.

He is searching in the wrong program. The Claude for Government admin portal isn't part of the Claude Desktop app. It opens in the browser, at the agency's Claude for Government address followed by `/gateway`. Which view opens there depends on the person's role. After the move from Claude for Government Web, the split is consistent: people work with Claude in the desktop app, and they use the browser only to sign in, view their account, and administer.